**Self-test: true or false on Claude Managed Agents session controls**

Judge each statement about Claude Managed Agents (beta) before reading its answer.

**1. A budget with `max_list_cost.amount` set to `"40"` allows forty dollars.**
False. The value is a string holding a whole number of US cents, so `"40"` is $0.40 and `"125"` is $1.25 USD.

**2. A cap can be attached to a session midway through its work.**
False. A session created without a budget cannot gain one, and a session whose cap was removed cannot receive another.

**3. After a `user.interrupt` event, a session can still show `running`.**
True. Normally the model response stops immediately, a running tool call may finish, and the session goes `idle` until your next message. A workflow run can keep it `running`, since an interrupt ends no run. Ask the agent to stop open runs with a `user.message`.

**4. Interrupting rolls back the agent's last actions.**
False. Whatever it did or sent stands.

**5. Archiving a session discards its history.**
False. Archiving retains the history and blocks new events. Deleting is the permanent option that removes the record, events and sandbox. Both require the session to be `idle`.

**6. A paused deployment can still be run by hand.**
True. Pausing blocks only new scheduled runs, whereas archiving ends the schedule for good. Neither stops sessions in progress, and neither does archiving the agent.

**7. Deleting a credential from its vault shuts down sessions that use it.**
False. They lose the secret without restarting, possibly after a delay, and must be interrupted separately. Tokens already fetched with the secret stay in the sandbox, so rotate a possibly exposed key at its issuing service.